Two pieces of Go code run side by side when custom tools in Claude Managed Agents are left to the SDK: the session tool runner and your own function that follows events. The function's lifetime bounds the runner's, which is why it has to survive dropped connections by reconnecting until the turn ends. Sending the `user.message` is also its job. The link between them is a context from `context.WithCancel`, given to `NewToolRunner` and cancelled by `defer stop()` in the function's goroutine.

```go
runCtx, stop := context.WithCancel(ctx)
go func() {
    defer stop()
    followSession(runCtx) // your event loop
}()
// pass runCtx to client.Beta.Sessions.Events.NewToolRunner
```